**Where does the Inspector store the Server Card after import? I can't find the card JSON in my catalog file.**

You can't find it because the card is never stored. When the MCP Inspector web client (2.21.0 or later) imports a server from a Server Card, the static JSON description of a remote MCP server, it saves an ordinary Streamable HTTP or SSE entry containing the URL and headers.

Just one card-specific item is kept: where the card came from. That goes in the `serverCard` field of the catalog, the Inspector's server list file, so the card can be found again later. To get the raw JSON during import, open the **Card JSON** section of the configuration step, which has a copy button.